To keep a session's `/workspace` files through a database restore of self-hosted Claude Managed Agents on Docker Compose, archive its volume with a throwaway container. Volumes are named `<project>-ws-<session-id>`, which supplies the two variables below. Because of the `&&`, the copy happens only if the volume check succeeds. The container then mounts the volume `readonly` and streams an archive through `docker run --entrypoint tar` on the `$project-sandbox` image.

```bash
project=<project>
session=<session-id>
docker volume inspect "$project-ws-$session" >/dev/null &&
docker run --rm --pull never --user 0 --entrypoint tar \
  --mount "type=volume,source=$project-ws-$session,target=/workspace,readonly" \
  "$project-sandbox" -C /workspace -cf - . > "workspace-$session.tar"
```